An insurance quoting app delivers the outcome of a slow pricing job seconds after its last successful exchange with Claude. The developer assumed that a recently used message thread was safe, yet the request fails with a 404.

With async tools in the Claude Messages API, a continue request (any request after the one that created the thread) that sends a result can return a 404 error with the code `thread_not_found`. Recent use doesn't prevent it. Some threads refuse late results altogether, and this error is the only signal that a thread is one of them.

The app should be ready for `thread_not_found` every time it sends a late result, meaning a result that arrives after the call's first one. Its handler recovers by replaying the conversation from the app's own copy in a new create request that includes the pricing result.